**`max_list_cost` and `"budget": null` in Claude Managed Agents session updates**

In Claude Managed Agents (beta), a session created with a budget has a cap on its list cost, and work pauses when the session reaches that cap. Two budget updates are accepted on such a session. Sending a new `max_list_cost` replaces the cap with a different one. Passing `"budget": null` removes the cap. After either update, work that paused at the cap resumes automatically. The field is spelled `maxListCost` in the Java and PHP SDKs and `MaxListCost` in the C# and Go SDKs.